The MCP Antitrust Policy, which governs participants in the Model Context Protocol project, describes itself as conservative. Its intent is to promote compliance with antitrust laws, and it is not meant to create duties or obligations beyond what those laws actually require. Where the policy and the antitrust laws are inconsistent, the laws preempt the policy and control.